`tres-export-3rd-party-contacts` runs at Step 6, Export Unidentified Addresses, of the `tres-onboarding` skill in the TRES Finance plugin for Claude Code. It extracts all unidentified external addresses from the entity's transactions and exports them as an XLSX workbook. The user then has to review that workbook and label each address with who it belongs to.